`rewindFiles()` in the Claude Agent SDK for TypeScript, the call that restores files, changed its behavior under the sandbox in version 0.3.326. On macOS, Linux and WSL, with the sandbox turned on, it began to leave some files untouched and to report those files as skipped. An app on these platforms should read the skipped files rather than assume that a rewind reached everything.